Someone on a paid Claude plan who wants to try Claude Code without pasting an install command into a terminal or authenticating a second time can do so from one app. The steps are a download, a sign-in with the paid plan, and a click on the tab labeled "Code." That app is Claude Desktop, which ships with Claude Code inside it, shares the signed-in account with it, and is the recommended way to begin.